# Sigma and Simon Data Compared: Two Companies Using AI Models Inside Snowflake

Anthropic's case study on Snowflake, a large North American software company on the Claude Platform, explains how enterprises use Claude through Snowflake to draw insights from structured and unstructured data under rigorous security standards. Claude operates within Snowflake's security perimeter, an arrangement that lets customers keep data governed as they build and deploy AI applications, and security was crucial to Snowflake's selection of Claude. Two companies quoted in the case study describe the effect in different terms.

| | Sigma | Simon Data |
|---|---|---|
| Speaker | Jake Hannan, Head of Data | Jason Davis, CEO and Co-Founder |
| What was accessed | "world-class AI models" | Claude 3.5 models |
| Where | Sigma's trusted Snowflake environment | Snowflake Cortex AI |
| Benefit the speaker claimed | Freedom to explore AI use cases | Unlocking value for shared clients more quickly |
| Security point | No worry about the safety of the team's data | Work is "secure and governed" |

Hannan's statement concerns exploration. He called access to the models inside Snowflake instrumental in letting his team try AI use cases without concern for data safety.

Simon Data's account concerns results. The company provides a composable customer data platform, abbreviated CDP, and the case study says it used Claude to uncover patterns and relationships in its data that were previously hidden, while maintaining strict governance standards. Davis added that generative AI is key to Simon Data's ability to easily extract unknown or untapped value from customer data in Snowflake.